Thousands of past exchanges with a Claude-powered ferry-timetable assistant sit in an S3 bucket. The developer wants to check a prompt rewrite against what passengers really ask and is ready to copy a few dozen conversations into the repository.

Production transcripts and logs are the highest-fidelity source of inputs for an eval, the set of examples on which a Claude app is run and graded. They may live in Datadog, a database, S3 or a logging endpoint. Being available today is not enough, however. Before pulling any sample, the developer confirms that the data is usable in practice by answering two questions. Is there a retention policy that will force this data to be deleted? Does it contain personally identifiable information (PII) that cannot sit in a repository? If either answer is yes, the raw transcripts should not simply be copied in, and the data needs different handling.